Devon, a QA engineer, wants a local test suite run every fifteen minutes on release day. He fills in the scheduling form in Claude Code Desktop and finds nothing shorter than an hour.

That limit belongs to the forms. Desktop scheduled tasks, which run on the user's own machine, have a minimum interval of 1 hour in the forms but 1 minute when Claude sets the schedule. Devon can open a local Desktop session and ask, "run the test suite every 15 minutes."

Two other properties help with unattended testing. A Desktop scheduled task gets its MCP servers from config files and connectors, and its permission prompts are configurable per task, so this task can have its own permission mode. Local tasks require Claude Desktop 1.1.5368 or later and fire only while the app is open and the computer is awake.